After editing a copy of a Go library on his laptop, a platform engineer wants his company's service to build against that copy so he can see whether the change works. The library is the Anthropic SDK for Go, whose module path is `github.com/anthropics/anthropic-sdk-go/v2`.

CONTRIBUTING.md in the anthropics/anthropic-sdk-go repository covers this case. To use a local version of the library from source in another project, he edits that project's `go.mod` file with a replace directive, an entry that points the module path at a directory on disk. The edit can be made from the command line:

```sh
$ go mod edit -replace github.com/anthropics/anthropic-sdk-go/v2=/path/to/anthropic-sdk-go
```

He substitutes the location of his own clone for `/path/to/anthropic-sdk-go`. The left side of the equals sign includes the `/v2` suffix.